All zeros and a `null` timestamp describe an idle environment in self-hosted Claude Managed Agents (beta): no items are waiting to be claimed, none are claimed but unacknowledged, and no worker has polled recently.

```json
{"type": "work_queue_stats", "depth": 0, "pending": 0, "oldest_queued_at": null, "workers_polling": 0}
```

A monitoring tool gets this object, with the current values for a given environment, by calling `GET /v1/environments/{environment_id}/work/stats` from outside the worker host.